`toolConfig.askUserQuestion.previewFormat` in the TypeScript Claude Agent SDK has session-wide scope. The setting chooses the format, `"markdown"` or `"html"`, of the `preview` mockups attached to options in `AskUserQuestion`, the tool Claude uses for clarifying questions. Whichever format is passed in the query options applies to all questions Claude asks in that session.

```typescript
options: {
  toolConfig: {
    askUserQuestion: { previewFormat: "html" }
  }
}
```